**Q: We installed a skill for the whole company and a hook injects its text into sessions. Why do the analytics show hardly any usage?**

Installing a skill or injecting its content isn't counted as use. In the Claude API's Get Skill Usage endpoint (`GET /v1/organizations/analytics/skills`, for Claude Enterprise organizations, with a `read:analytics` key), both `distinct_user_count` and `invocation_count` count only explicit activations. An activation happens when the model invokes the skill, or a user invokes it with the skill's slash command, and the skill's instructions are read into context as part of that invocation. A skill that is only installed or listed as available adds nothing. Neither does skill content that reaches the context some other way: preloaded, injected by a hook, or read as a plain file. Your hook-injected sessions fall into that excluded group.